**I got valid JSON back, but the job hadn't finished. Isn't a structured output the final answer?**

Our pipeline on the Claude Messages API stores the first schema-conforming response and closes the task. After we moved a slow tool to async results, some stored answers were premature.

**Answer:** Structured outputs are supported with async tools, but JSON arriving doesn't prove the work is over. Claude may end its turn while a call that you answered with `status: "running"` is still in progress, and that response can be JSON. There are two fixes. Add a field to your schema that states whether the work has finished, or look at your own list of running calls before accepting the response as final. The API doesn't report which calls are running, so your application has to track them.